The default server timeout, the 60 minutes that the API works on a single request unless told otherwise, is too long for Resumable Messages (beta) on Claude Models on Google Cloud (Anthropic managed). A request on this platform can end once 30 minutes have passed, half an hour ahead of the default. Because the timeout was never reached, the turn had no chance to pause at it, and no resumption token is returned. Shortening the timeout to between 15 and 29 minutes with `server_timeout_minutes` lets the pause come first.